The production prefix-mismatch setting, `prefix_mismatch_behavior`, is handled as a separate change and the final one in a Claude API preserved-thinking migration. Preserved thinking, found on models like Claude Mythos 5.1, invalidates thinking blocks when earlier conversation content is edited. The setting diff has two preconditions. The slice, a test set of conversations replayed to measure breaks, must show zero new dropped blocks for every cause that was fixed. The user who owns the integration must also approve it explicitly.